**I'm new to the Anthropic Terraform provider and poking around `anthropic_beta_bedrock_agent`. I found `except` and `only` for server tool results, so I went looking for the same thing for links that users type into messages. Where are they?**

They don't exist for user messages. The relevant attribute is `tools.agent_toolset_20260401.configs.web_fetch.url_sources.user_input`, which says whether URLs in the text of user messages may be fetched by the Managed Agents agent on Amazon Bedrock. It has just two read-only variants, `all` and `none`, and it is null when not set, which allows those URLs. The sibling attribute `server_tool_results`, covering results of the `web_search` and `web_fetch` tools, has four variants: `all`, `none`, `except` and `only`. The last two each carry a `tools` list.